**My report-building tool on the Messages API is slow. Is there a supported way to say "still working on it" and deliver the output later?**

There is: async tools, launched on the Messages API on December 9, 2026. Your application answers the tool call right away with a `tool_result` block whose `status` field is set like this:

```json
"status": "running"
```

Claude keeps working in the meantime, and you send the tool's actual result once the report is ready.

Check support before you rely on this, because it depends on the platform and the model. On the Claude API, look up your model in the Models API and read `capabilities.async_tools.supported`. The launch also added a wait tool to declare in `tools`, which Claude calls when it has nothing else to do or say until a result arrives.